**`cited_text` versus the answer's own wording**

`cited_text` reproduces the cited blocks of a `search_result` in full, while the answer text beside it may paraphrase or use only a portion. In the Claude Messages API, `claude-opus-5-6` cites whole text blocks and cannot point at a substring within one.

```json
{
  "type": "text",
  "text": "Checkout is at 11 a.m.",
  "citations": [{
    "type": "search_result_location",
    "cited_text": "Guests check in from 3 p.m. and check out by 11 a.m. Breakfast runs until 10 a.m.",
    "source": "kb://hotel-faq",
    "title": "Hotel FAQ",
    "search_result_index": 0,
    "start_block_index": 0,
    "end_block_index": 1
  }]
}
```